**Q: Quick check on a config review. The pull request raises our model gateway's read timeout to 20 minutes for a non-streaming self-hosted Claude Managed Agents server. Approve?**

Ask two questions before approving. First, does it cover the proxies? For non-streamed replies, the read timeouts have to be raised on the gateway's proxies as well as on the gateway, so a change that touches only the gateway is incomplete when proxies are present.

Second, is 20 minutes the right number for this server? The target is the value of `limits.model_call_timeout`. Twenty minutes is its default, so the figure is correct if nobody changed that limit. If someone did, match the gateway and its proxies to the configured value.